**I launched a Managed Agents session an hour ago and forgot to limit spend. I assumed I could just add a budget with `sessions.update`. Can I?**

No. In Claude Managed Agents (beta header `managed-agents-2026-04-01`), a budget, meaning the enforced spend cap on one session, can be attached only when the session is created. Leaving the `budget` field out of `sessions.create` gives you an uncapped session, and that session can never gain a budget afterwards. `sessions.update` changes the cap only on sessions that started with one. Decide before creating each session, and include the field whenever you want a ceiling, for example `{"type": "limit", "max_list_cost": {"currency": "USD", "amount": "500"}}` for $5, since the amount is in cents.